**Got `retries_exhausted` on an idle event and my Python loop for Claude Managed Agents workflow runs kept on reading. Bug?**

That's intended. In Claude Managed Agents (beta), a loop that follows dynamic workflow runs leaves at `session.status_idle` only when two conditions hold at once: the set of open runs (created but not yet ended) is empty, and `event.stop_reason.type` is `"end_turn"`.

```python
case "session.status_idle":
    if not open_runs and event.stop_reason.type == "end_turn":
        break
    # Any other idle: still waiting. Handle budget_reached and retries_exhausted here.
```

Other stop reasons, `budget_reached` and `retries_exhausted` among them, fall through, and you write their handling in that branch. `retries_exhausted` means the agent gave up on an error, so don't count it as done. If the session goes `running` again on its own, wait for the next idle. Otherwise send a `user.message` to let the agent continue, or read each run's result from its `workflow_run.status_ended`.